**Worked Example: Mapping a Product Review to Commerce Layer Metrics Tools**

An analyst wants to review one product using her organization's Commerce Layer data. She finds Commerce Layer Metrics among the plugins in the Claude marketplace and uses its "Add to Claude" button to add the Commerce Layer Metrics MCP server, which exposes tools for the Commerce Layer Metrics API. The listing provides only the names of the tools, so she plans her review by pairing each question with a name.

1. Her first question is which products lead sales in each market, and she notes `best-selling-products-by-market`.
2. To learn who purchased the product under review, she picks `customers_that_bought_a_specific_product` and copies its underscores exactly, since the other multiword names use hyphens.
3. For items that shoppers buy in combination, she writes down `frequently-bought-together-products`. She also records `fbt`, which the listing shows as its own tool.
4. Recent carts in one market that hold the product point her to `last-carts-with-a-specific-product-from-a-specific-market`.
5. Order size across countries corresponds to `number-of-products-per-order-by-country`.

Her remaining questions concern cart and return history in general. The cart tools are `carts-breakdown`, `carts-date-breakdown`, `carts-search` and `carts-stats`. Returns have a parallel group of four, made up of `returns-breakdown`, `returns-date-breakdown`, `returns-search` and `returns-stats`. Her finished plan therefore draws on six product-focused tools, four cart tools and four return tools.